**`web_search_requests` and `web_fetch_requests`**

`web_search_requests` and `web_fetch_requests` are the request counts inside `server_tool_use` on the `session.usage` event in Claude Managed Agents (beta). Searches are priced into list cost per request. The fetch count reads `0`, because web fetch requests have no per-request charge and aren't metered. The surrounding event is a snapshot of cumulative usage, and it also holds the session's token totals, `list_cost`, `active_seconds` and, when the session has one, its `budget`.